**Fork or params? I need new tools mid-conversation in Claude's SDK thread helper, and my history has thinking blocks in it.**

Use `params` on the affected models: Claude Fable 5.2, Claude Mythos 5.2, Claude Fable 5.1, Claude Mythos 5.1, Claude Opus 5.6, Claude Opus 5.5, Claude Sonnet 5.6, Claude Sonnet 5.5 and Claude Haiku 5.5. On these, changing `system` or `tools` through a new or forked message thread (beta, Messages API) makes the existing `thinking` and `redacted_thinking` blocks invalid, and the create request carrying the full conversation can return a 400.

A fork keeps those blocks, so it can't leave them out. Take the helper's `params`, remove every `thinking` and `redacted_thinking` block from `messages`, set the new tools, and start the new thread from that. The model then answers without its earlier reasoning.